**A contract's life, as seen by the contract-review skill's SaaS example**

The SaaS example for the contract-review skill in Anthropic's Small Business plugin reviews a made-up 12-month software subscription for a consulting firm. Its advice can be arranged along the life of the contract.

**Before signing.** The review runs from a short contract summary through red flags (push back before signing), yellow flags (negotiate if possible), green key terms to note and a negotiation playbook table. It ends with a disclaimer, "This is not legal advice. For binding decisions, consult an attorney.", and a note that a redlined DOCX was exported. That document marks the suggested changes in tracked-changes format and is named on the pattern contract-review-redline-[date].docx.

**At signing.** Auto-renewal is a red flag. The firm is advised to ask for a 30-day opt-out or a vendor obligation to send a reminder. As an alternative, it can calendar the opt-out deadline right away.

**During the term.** The key terms note that payment is auto-charged, so a lapsed card suspends service. Credits under the uptime service level agreement (SLA) arrive as account credits rather than cash. Governing law and the venue for disputes are recorded in the same list.

**At least 60 days before the term ends.** Under the clause as drafted, written notice of non-renewal is due by this point. Missing the window commits the customer to another year.

**Before cancelling.** The data export should be planned now, because the export window after termination is limited; in the sample contract it lasts 30 days.